`/claude-api migrate` is the subcommand of the `claude-api` Agent Skill that moves a codebase to a newer Claude model. In Claude Code, a whole-project run looks like this:

```text
/claude-api migrate this project to the latest Claude Opus model
```

For a partial migration, put the scope in the prompt. A directory can be named with a phrase like `everything under src/`, and individual files with a phrase like `apps/api.py and apps/worker.py`.